**`notify` on `ComponentContext` and on `ActionContext`**

`notify` exists on two TypeScript interfaces in the UI state and components design of the claude-agent-sdk-demos email agent, with different signatures. On `ComponentContext`, which gives components backend operations, it accepts a message and an optional type: `'info'`, `'success'`, `'warning'` or `'error'`. On `ActionContext`, the object passed to action handlers, it accepts the message string alone.

```typescript
// ComponentContext
notify(message: string, type?: 'info' | 'success' | 'warning' | 'error'): void;

// ActionContext
notify: (message: string) => void;
```